**Is there one Anthropic API that reports tokens and spend? We run both a Claude Console org and a Claude Enterprise org.**

Yes. The Usage and Cost Analytics API covers both Claude Console organizations and Claude Enterprise organizations. It launched in beta on October 29, 2026, so requests need the `analytics-usage-cost-2026-08-24` beta header. There are two endpoints, one for token usage and one for cost:

```
/v1/organizations/analytics/usage
/v1/organizations/analytics/cost
```

If either organization already has reporting code on the older Usage and Cost API or on the usage and cost reports of the Claude Enterprise Analytics API, that code sits on what are now legacy APIs. Those remain supported, and Anthropic publishes a migration guide for each.